`transporter` is a key in the `requestOptions` argument of Anthropic's PHP SDK that supplies the HTTP client for one request. For Claude Managed Agents event streams (beta namespace), its value should be a Guzzle client constructed with `['stream' => true]`, passed to `streamStream()` next to the session ID. Other calls continue with the default client.

```php
$streamingClient = new GuzzleHttp\Client(['stream' => true]);

$stream = $client->beta->sessions->events->streamStream(
    $session->id,
    requestOptions: ['transporter' => $streamingClient],
);
```